Sometimes a team wants to know why a bug happens without getting a fix yet. Asking Claude for just the cause produces a write-up of its findings in the bug report's thread, with the code left untouched and no pull request created. This diagnosis-only request is one of the ways to use Claude Tag, where the person asking sets how far Claude takes the work.